**Incident report: a crossword-hint job stopped on January 5, 2026**

*Summary.* A nightly batch script that generated crossword hints through the Claude API began receiving an error on every request.

*Cause.* The script's configuration still named this model:

```
claude-3-opus-20240229
```

That identifier is Claude Opus 3, which Anthropic retired on January 5, 2026. All requests to it return an error from that date, so retrying could not help.

*Options considered.* Researchers can request ongoing API access to Claude Opus 3 through the External Researcher Access Program. The hint job was a product feature and had no research purpose, so the team took the recommended upgrade, Claude Opus 4.5, described as significantly more intelligent at a third of the cost. Claude Opus 4.5 had launched on November 24, 2025 as Anthropic's most intelligent model at that time. It targeted complex specialized tasks, professional software engineering and advanced agents, brought step-change improvements in vision, coding and computer use, and was priced below earlier Opus models.

*Follow-up 1.* An audit found a second script on Claude Haiku 3.5. Its deprecation had been announced on December 19, 2025, so the team scheduled a migration for it as well.

*Follow-up 2.* A week after the incident, an engineer reported that the runbook's link to `console.anthropic.com` opened a different address. This was expected: on January 12, 2026 the Claude Console moved to `platform.claude.com`, and existing links and bookmarks kept working through an automatic redirect. The runbook was updated to the new address.